**Q: Going by its name, I figured pulumi-arm-to-pulumi handles ARM templates and nothing else. We wrote everything in Bicep, so are we out of luck?**

Bicep is covered. The `pulumi-arm-to-pulumi` skill, part of the Pulumi plugin for Claude, converts or migrates Azure ARM templates, Bicep templates or code to Pulumi. ARM here stands for Azure Resource Manager. The skill's description in the Claude plugin marketplace names Bicep templates alongside ARM templates, so a Bicep codebase falls within its stated scope. That scope also includes importing existing Azure resources, which matters when the resources are already running in Azure and need to be brought into Pulumi as part of the migration.